Impatient to get a demo working, an engineer on an insurance-claims triage product proposes a match rule broad enough to accept staging jobs, nightly scripts, and production alike. All of them get tokens from the same identity provider.

A broad rule is risky for a Linked billing app (beta). `auth.claude.com`, Anthropic's authorization server, accepts any token from the selected identity provider that matches the app's client authentication settings, so the nightly scripts could pass as the app.

On the **Client authentication** tab in the Claude Console, there are two ways to define the match. A **Subject pattern** is compared with the token's `sub` claim. Alternatively, claim conditions can be set under **Advanced match options**. Whichever the engineer picks should be as narrow as the back end allows, here covering just the service that calls `auth.claude.com`.